Allow "Always allow" for connector tools is an organization setting that governs Cowork in Claude. Users in Cowork can choose Always allow for Microsoft 365 connector tools only while this setting is on. Always allow is the tool permission under which Claude may use a tool without asking anyone first, so with the organization setting off, Cowork users can't select it for those tools.